**Questions and Answers on the Intuition Pumps Workflow**

These answers concern the Intuition Pumps reference in the scientific-problem-selection skill of Anthropic's Bio-Research plugin, which guides scientists through generating and evaluating research ideas. Its "intuition pumps" are systematic prompts, and its "traps" are common ideation mistakes.

**Can something that never happens be a research topic?**
Yes. Intuition Pump #7, "Dogs That Don't Bark," holds that "Absence can be as informative as presence" and asks why something doesn't exist or occur. Its examples include "Why do some catalytically inactive enzymes persist through evolution?" and "Why don't certain cell types exist in certain tissues?"

**How can expertise work against a scientist?**
The trap named The Truffle Hound describes someone so skilled in one system or technique that questions of biological import go unasked. The test is whether biological curiosity or technical capability is driving the question. As an illustration, the skill prefers "How do signaling pathways and cytoskeleton coordinate to control wing development?" over the weaker "What is the role of p190 RhoGAP in wing development?"

**Is a highly specific plan always a good sign?**
No. Under Too Many Fixed Parameters, the skill warns that settling too many parameters at the outset yields a poor match between technique and application. A plan to use spatial transcriptomics to study antigen-presenting cell and T cell interactions in the tumor microenvironment has already fixed its technique, cell types and context, so the failure of any assumption sinks the project. The self-check is whether more than 2 parameters were fixed before starting.

**What does the user receive at the end?**
The skill directs Claude to produce a 2-page Problem Ideation Document as the final deliverable. Its fields include "Intuition Pump(s) Used" and "Traps Avoided."